**Flagged messages recorded with a user profile**

Some messages that Anthropic flags for review were recorded with a user profile, whose ID begins with `uprof_`. Fetching one of them with the beta Get Review Item endpoint of the Claude API's Compliance API (`GET /v1/compliance/review/items/{item_id}`) calls for that profile's ID in the request, passed in the header `anthropic-user-profile-id`. A message that has no recorded profile is requested without the header. The endpoint takes two other headers as well, `anthropic-beta` and `anthropic-version`, and both are optional.